**Metadata missing from the work item JSON**

*My `ant beta:worker poll --on-work` script parses the work item on standard input and looks for the S3 path I set in session metadata. It's never there. I assumed the work item was a full copy of the session. Is this a bug?*

This is expected behavior. A work item is what a worker claims from a self-hosted environment's work queue in Claude Managed Agents (beta). It includes the session's ID, and it leaves out the session's metadata. Your file references therefore can't come from the work item, however you parse it.

Treat the ID as a lookup key. Call `GET /v1/sessions/{session_id}` with it, and take your S3 path from `metadata` on the session that comes back. With the Python SDK poller, the session ID of a claimed item is `work.data.id`.